Claude Whiteboards offers two routes for a board once the team has finished brainstorming. Claude can turn the board into a doc or a deck. Alternatively, the user can take the board into one of three other tools and carry on there: Lucid, Miro, or Vani by Zoho. Anthropic listed these options in its changelog entry announcing the beta on November 10, 2026.